Real-time UI updates and participant events inside a Zoom meeting are handled on the client side in the approach that the Zoom plugin for Claude lays out. The work begins with the `zoom-rest-api` skill and moves on to `zoom-meeting-sdk`, the skill for Zoom's Meeting SDK. The plugin's guide to retrieving meeting details and subscribing to events calls this Pattern 3, client-side SDK events.